**Q: Do I need both Gradle and Maven installed to try the Claude API from Java? I only have Maven on this machine.**

Maven alone is enough. The Java version of the Claude API quickstart supports two build tools, and you pick one of them. With Gradle the build file is `build.gradle.kts`, and with Maven it is `pom.xml`. The tool you choose has to be on your `PATH` so that you can call it from the terminal. You also need a JDK of version 25 or later, so check which JDK you have before you start. Once the project is set up, Maven users run the quickstart program with `mvn compile exec:java -Dexec.mainClass=QuickStart`, and Gradle users run it with `gradle run`.